**Q: HIPAA configuration is on. The skills bundled with Claude Code are gone, and so is our org's plugin marketplace. One fix or several?**

One. An Owner needs to turn on the setting named Skills, in the "Policy" tab of Organization settings > Plugins & skills. On a HIPAA-ready Claude Enterprise plan with the HIPAA configuration applied to Claude Code (local mode) and Cowork (local mode), that setting controls three things that are off until it is enabled: the skills that ship with Claude Code, the skills in a member's Claude account (whether the member uploaded them or the organization provided them), and the organization plugin marketplace. None of the three falls under Anthropic's Business Associate Agreement (BAA), even with Skills turned on.